**When Files and Skills reached general availability in the C# SDK**

General availability of the Files and Skills APIs reached C# developers on 2026-08-19. A developer who wants the computer use toolset, the browser use toolset, or client helpers that read the workspace ID out of response headers can trace those features to that day too. All of them shipped in version 12.41.0 of the Anthropic C# SDK.